A bakery owner is opening a second shop. She needs a blog post, a few social updates and a press release about it, and she knows that each of these should look different. She would also like the blog post to turn up in search results.

The `/draft-content` command in the Marketing plugin for Claude fits this job. It drafts six kinds of content: blog posts, social media, email newsletters, landing pages, press releases and case studies. The drafts come with channel-specific formatting, so each piece is shaped for the place where it will appear. They also come with SEO recommendations, meaning suggestions for search engine optimization.

With the plugin added to Claude, she runs:

```
/draft-content
```

All three pieces she needs are among the six types the command covers, as is an email newsletter if she decides to send one.